**A credential that survives its creator's departure**

Staff turnover doesn't switch off access to Claude's Slack settings. If the primary owner who issued a key for the beta Claude Tag API leaves the company, requests sent with that key still work, because the key is the organization's property. This is how an Enterprise Admin API key behaves in a Claude Enterprise organization. Two rules come with it: don't share the key, and keep it out of source control. Claude Tag API sample code reads the key from `ANTHROPIC_API_KEY`.